**Delete User Profile on Google Cloud (Anthropic managed)**

On Google Cloud (Anthropic managed), the Claude Delete User Profile endpoint is reached through `claude.googleapis.com`:

```bash
curl https://claude.googleapis.com/v1/projects/$ANTHROPIC_GOOGLE_CLOUD_PROJECT/locations/global/claudeOrganization/invoke/v1/user_profiles/$USER_PROFILE_ID \
    -X DELETE \
    -H 'anthropic-version: 2026-10-21' \
    -H "Authorization: Bearer $(gcloud auth application-default print-access-token)"
```

The URL contains the Google Cloud project and the `global` location, and it ends with `/v1/user_profiles/` followed by the profile's `uprof_` ID. The bearer token comes from the `gcloud auth application-default print-access-token` command. The profile's ID should no longer be sent by the time the delete is issued.